**Referring to a memory whose path may change**

Retrieving, updating or deleting a memory in a memory store requires passing its unique identifier, a value beginning with `mem_`. A change to the memory's path leaves that identifier as it was, so the same value still refers to the memory afterwards. When memories are listed with the Anthropic Terraform provider, the identifier appears as `id` on each item of the `anthropic_beta_bedrock_memories` data source.